**The TypeScript type-safety example in plugin-dev's guide**

Plugin-dev's system prompt design guide uses an illustrative TypeScript type-safety agent to correct three pitfalls: vague responsibilities, missing process steps and undefined output. The agent's responsibilities become specific: find missing type annotations and improper 'any' usage, and recommend type improvements with examples. Its output is a Type Safety Report with Summary, Issues Found and Recommendations headings. Its method is spelled out as a numbered list:

```markdown
**Analysis Process:**
1. Read code files using Read tool
2. Scan for type annotations on all functions
3. Check for 'any' type usage
4. Verify generic type parameters
5. List findings with file:line references
```